The Microsoft 365 connector in Claude for Government connects Claude Desktop to an agency's Microsoft 365 content. It lets Claude read and search Outlook mail, the calendar, and files stored in OneDrive and SharePoint, and read Teams chats. Four further actions depend on the write permissions chosen when the connector is configured: sending mail, changing calendar events, creating or replacing files, and posting in Teams.